Under Docker Compose, the `cma-server` service of self-hosted Claude Managed Agents gets the key for signing agent tokens through a different set of volumes. Remove its `volumes: *server_mounts` line in `docker-compose.yml` and uncomment the `volumes:` block that follows. Repeat your `x-server-mounts` edits in that block, because the service stops reading the list. Before this edit, if the archive includes a `compose` directory, relocate the agent identity key's directory:

```bash
mv agent-identity compose/agent-identity
```